**Structure of `content_scan` and the scan it reflects (Plugins API)**

The `content_scan` field on a Claude Enterprise Plugins API plugin is an object with three members: `status`, `assessment`, and `reason`. It describes one scan of the served version, the version members receive. If that version was never scanned, `content_scan` is `null`. A version can have several scans, and the API then picks the newest completed one, if there is one. A later scan that is `processing` or `errored` does not displace it.